Beyond its required `id`, `prompt` and `results`, an `Example` (one eval row in hillclimb state schema v2, from the claude-api skill) accepts four optional fields:

```ts
split?:       "train" | "val" | "test",
tags?:        string[],
meta?:        { [k]: any },
attachments?: Attachment[],
```

`split` takes exactly one of the three listed values. `tags` is an ordered array of strings. `meta` is an open object for arbitrary sidecar data, and `attachments` lists the row's input artifacts. Any of the four can be left out, since the renderer shows what is present and hides what is absent.